A bookkeeper named Olu uses a bundle in Cowork that links Claude to two outside services. He has stopped using one of them and wants to cut that link while keeping the rest. Over the summer he may want to pause the whole bundle.

Cowork handles these two wishes with different controls. The bundle is a plugin, and opening it under **Customize > Plugins** shows its skills, connectors, agents, and hooks. Connectors are the MCP servers that give Claude access to an external service, and each one is connected or disconnected on its own from the **Connectors** tab. Olu disconnects the unused service there and leaves the other connected. When summer comes, he selects **Disable plugin**, which turns the whole plugin off.